**Do I have to list the store to find a memory I just added?**

*My script adds a preference to a Claude Managed Agents memory store, then lists everything and searches by path to get the ID for a later edit. Feels clumsy.*

The lookup is unnecessary, since the create call returns the new memory object. Keep that return value; its `id` is the first argument of a later `memories.update`. With the Python SDK:

```python
mem = client.beta.memory_stores.memories.create(
    store.id,
    path="/preferences/formatting.md",
    content="Always use tabs, not spaces.",
)

client.beta.memory_stores.memories.update(
    mem.id,
    memory_store_id=store.id,
    path="/archive/2026_q1_formatting.md",
)
```

Be ready for one failure: the create returns `409` (`memory_path_conflict_error`) if a memory already exists at `/preferences/formatting.md`. These are public beta calls, and the SDK applies the `agent-memory-2026-07-22` header on its own.